**Why to test from a staging URL**

A staging deployment, or any address other than the listing's, is the URL to use when a server already in Claude's Connectors Directory is added as an organization's custom connector for testing. A connector sharing the listing's URL lacks the setup entry point until Anthropic either marks the listing as supporting the feature or turns it on for that organization. The entry point is the **Auto-connect** row, and the feature is Enterprise Managed Auth, available on Claude Team and Enterprise plans.